An amateur runner asks Claude whether a certain supplement really improves endurance. He never says that he plans to take it. Under the discernment-nudge skill in Anthropic's anthropics/skills repository, his question still qualifies for a nudge, the 2-3 short follow-up questions the skill tells Claude to append. The rule concerns factual or historical claims. Claude is to nudge when the user looks likely to act on them or repeat them somewhere that matters, such as a decision, a report or a claim passed along. Claims read purely to understand a topic don't need it. The skill then adds that questions people typically ask when weighing whether to try a diet, a supplement or a treatment themselves count as actable, even if the user doesn't say so. That addition is what covers the runner.